**Safety by Design at Anthropic**

Safety by Design is the approach Anthropic takes to child safety. The name refers to principles for generative AI published by two organizations, Thorn and All Tech Is Human, and Anthropic is a signatory to those principles. Its progress on them is reported in the Transparency Hub. For developers building on Anthropic's API, this is the framework behind the child safety protections that Anthropic applies across its platform.